A developer on a recipe app has packaged his formatting rules so Claude can reuse them, and he labels the package `Claude_Recipe_Helper`. That label breaks the naming rules for Agent Skills, the packages of instructions that Claude loads when they are relevant.

The label lives in the `name` field of the YAML frontmatter at the top of the Skill's `SKILL.md` file. It can be at most 64 characters long and may use only lowercase letters, numbers and hyphens. XML tags are not allowed, and neither are the reserved words `anthropic` and `claude`.

His draft has capitals and underscores, and lowercasing it would still leave the reserved word. A valid version drops all three problems:

```markdown
---
name: recipe-helper
description: Formats recipes in the app's house style. Use when the user submits or edits a recipe.
---
```